**Q: Our logs record `stop_reason` for every Claude Messages API response. For an exchange where Claude uses one tool once, which values should appear, and in what order? I assumed one value per user question.**

Expect two, because that exchange spans two responses. The first response reports `"tool_use"`. Claude has asked for a tool to be run and is waiting for its output. Your code runs the tool and sends the output back in a `tool_result` block, and the response to that second request reports `"end_turn"`, with natural-language text meant for the user.

The single-tool calendar example in Anthropic's "Build a tool-using agent" tutorial (Python, `claude-opus-5-6`) prints both values, shown here without the lines between them:

```text
stop_reason: tool_use
stop_reason: end_turn
```